**Switching models means revisiting the level**

Moving a computer use agent from Claude Opus 4.6 to Claude Opus 4.7 changes the recommended starting point from `medium` to `high`. Internal benchmarking favors `medium` on Claude Opus 4.6 and Claude Sonnet 4.6 for its accuracy-to-cost ratio, whereas Claude Opus 4.7 defaults to `high` and drops to `low` when throughput is high or cost is a concern. These are values of the `effort` setting, and the guidance applies to the `computer_20251124` tool version, which needs a beta header.